**Q: A coworker pasted me a Claude Code install command that ends in `@` plus some name I've never seen. Doesn't Claude Code already know every plugin catalog?**

It doesn't. The name after `@` is the marketplace, meaning the catalog that the plugin comes from. Claude Code adds Anthropic's official marketplace, `claude-plugins-official`, for you, and it does so the first time you start an interactive terminal session. That is why this command needs no preparation:

```text
/plugin install commit-commands@claude-plugins-official
```

Any other marketplace takes one extra step. When the `@` name in your coworker's command is something other than `claude-plugins-official`, add that marketplace to Claude Code first, and then run the install command.